A translation agency's developer wants Claude Fable 5.2 to translate whole novels' chapters on Bedrock, finishing cut-off output in later requests. She assumes that both Bedrock offerings support the same models.

They don't. Resumable Messages, the beta feature that continues a paused turn with a resumption token, have a different model list on each:

| Model | Amazon Bedrock | Amazon Bedrock (bedrock-runtime) |
| --- | --- | --- |
| Claude Fable 5.2 | Not listed | Listed |
| Claude Mythos 5.2 | Not listed | Listed |
| Claude Mythos 5 | Listed | Not listed |
| Claude Opus 5.6 | Not listed | Not listed |
| Claude Sonnet 5.6 | Not listed | Not listed |

For Claude Fable 5.2 she therefore needs Amazon Bedrock (bedrock-runtime), where the feature works through InvokeModel only, with the `resumption-2026-10-08` beta header. Neither offering has the feature in AWS GovCloud.